# How to store a static bearer token in a Managed Agents vault

In Claude Managed Agents, a vault holds credentials. A static bearer credential pairs a fixed token, such as an API key or personal access token, with the URL of the MCP server that receives it. You create one through the Claude API's beta Create a Credential endpoint.

**1. Send the request.** POST to the vault's `credentials` path on `api.anthropic.com`:

```bash
curl https://api.anthropic.com/v1/vaults/$VAULT_ID/credentials \
    -H 'Content-Type: application/json' \
    -H 'anthropic-version: 2026-10-21' \
    -H 'anthropic-beta: managed-agents-2026-04-01' \
    -H "Authorization: Bearer $ANTHROPIC_API_KEY" \
    -d '{
          "auth": {
            "token": "bearer_exampletoken",
            "mcp_server_url": "https://example-server.modelcontextprotocol.io/sse",
            "type": "static_bearer"
          },
          "display_name": "Example credential",
          "metadata": {
            "environment": "production"
          }
        }'
```

Two different secrets appear here. The `Authorization` header carries your Anthropic API key, while `auth.token` is the token meant for the MCP server.

**2. Record the ID.** The reply is a `BetaManagedAgentsCredential` object. Its `type` reads `"vault_credential"`, and its unique `id` begins with `vcrd_`.

**3. Check the echo.** The `auth` object comes back with just two members, `type: "static_bearer"` and `mcp_server_url`. The token is left out, because responses never carry sensitive fields.

**4. Confirm the bookkeeping.** `vault_id` names the vault that owns the credential, and `metadata` returns your string key-value pairs. `created_at` and `updated_at` are RFC 3339 timestamps. `display_name` is optional and can be null. `archived_at` gives the time of archiving and is null for a credential that isn't archived.